Risk detection can be absent from a self-hosted Claude Managed Agents console because the servers' database role has no privileges on the new tables. The startup log reports this with `lacks privileges` or `could not be checked`. Operators who run `cma-server migrate` themselves should run it as the role that owns the tables, with `CMA_STORE__MIGRATE_GRANT_TO` set to the servers' role, and restart the servers afterward. A Kubernetes deployment instead puts the role's name in the values file and applies the change, using the key `migrate.grantTo`.